`user_profile_billing_not_authorized` is the error that follows the removal of a test user from a Linked billing app (Claude Platform OAuth, beta). Removal ends the connections that the person approved. New requests that bill those organizations typically stop within about 10 seconds and are refused with this error. A request with an ended connection's access token can get a `401 authentication_error` instead.